Before a board briefing, a deputy general counsel wants to quote a specific article number and annex of the EU AI Act taken from an AI-drafted review. A wrong number in front of the board would be embarrassing.

The use-case-triage skill in Anthropic's claude-for-legal ai-governance-legal plugin marks such model-knowledge references `[verify-pinpoint]`. A pinpoint citation points to a precise spot in a text: a specific article number, annex reference, subsection letter or paragraph number. According to the skill, these carry the highest fabrication risk and should always be verified against a primary source.

The EU AI Act gets a particular warning. The skill notes that its article numbers shifted during consolidation, so every pinpoint cite to the Act should be verified against the Official Journal text. The deputy should check both the article and the annex there before quoting them.